`psql` and `redis-cli` are the database clients in a Claude Managed Agents (beta) cloud sandbox, the Anthropic-managed Linux container for `cloud` environments. They belong to PostgreSQL 16 and Redis 7 respectively, and the matching servers are installed too, though neither one runs by default. SQLite is supplied differently, through language bindings. Python's module is one such binding:

```python
import sqlite3
```